Automatic caching, the Claude Messages API mode set by a top-level `cache_control` field, splits each request of a conversation into a part read from cache and a part written to it. In the example below, User(n) and Asst(n) are the nth user and assistant turns, and System is the system prompt.

- Request 1 ends at User(2). All of it is written to cache.
- Request 2 ends at User(3). System through User(2) is read; Asst(2) and User(3) are written.
- Request 3 ends at User(4). System through User(3) is read; Asst(3) and User(4) are written.